**Plan: rotate our MCP tunnel token in the Console on Friday evening, push it to the servers Monday. Any harm?**

Yes, that leaves your hosts exposed to an outage all weekend. On a manually provisioned MCP tunnel (research preview on Claude Platform) running under Docker Compose, clicking **Rotate token** in the Claude Console makes the old token invalid at that instant. Until a host has the new `TUNNEL_TOKEN`, any restart of its cloudflared container, whether from a crash or a host reboot, leaves it unable to reconnect.

Click the button only when you can finish the job. On each host, from `mcp-tunnel/`, set the new token and restart cloudflared right away:

```bash
export TUNNEL_TOKEN='eyJ...'
docker compose up -d cloudflared
```